Getting a summary of a Word, PDF or text document, or of an earlier version of one, is possible from Claude when the file is stored on the European collaboration platform Voltn. The feature comes from the Voltn connector in the Claude marketplace, which lets Claude read those three kinds of documents and summarize them for the user.